Before a dental office adds a new tool to Claude, its part-time IT helper, Devon, likes to write down which address the tool talks to. The office manager wants to link the practice's GoHighLevel customer system to Claude, and Devon is asked where that link goes.

The answer is in the listing for MakeBox for GoHighLevel, a Claude marketplace plugin that connects the GoHighLevel CRM (customer relationship management system) to Claude through MakeBox MCP. Among the items the plugin includes is a connector named Makebox Ghl, and the listing says that it connects to mcp.makebox.ai. Devon's note therefore has two entries: the connector is Makebox Ghl, and the address is mcp.makebox.ai. The plugin also bundles skills, such as makebox-ghl, which sets up and uses the MakeBox GoHighLevel MCP connection.